**What an Agent SDK approval handler knows about a request**

To decide on a tool call, a Claude Agent SDK `canUseTool` callback needs to know which tool Claude chose and with what parameters. The first arrives as `toolName` (for example `"Edit"`, `"Bash"` or `"Write"`) and the second as `input`, whose contents differ per tool. Proposed `PermissionUpdate` entries for avoiding repeat prompts may appear as `suggestions` in a third argument, alongside a cancellation signal that is an `AbortSignal` in TypeScript and only reserved for future use in Python. That third argument is called `options` in TypeScript and `context`, of type `ToolPermissionContext`, in Python.